**1.36.3-gke.1767000 and 1.37.2-gke.1325000 divide the migration paths**

These two Google Kubernetes Engine (GKE) versions split clusters into three groups when self-hosted Claude Managed Agents sandboxes still use the Agent Sandbox `v1alpha1` API.

- **Below the first:** GKE serves `v1alpha1`. Hold upgrades, then move to `v1beta1`.
- **From the first, but below the second:** Both APIs are served and unmoved sandboxes can break. Hold upgrades and move immediately.
- **The second or later:** `v1alpha1` is removed, and no sandbox starts without the move. Recover the cluster, and don't start with the move.